A museum gives its seasonal tour guides email addresses on its domain but has never added them to its central sign-in system. Some guides use personal Claude accounts under those addresses. IT coordinator Beatriz is about to move all personal accounts into the museum's Claude Enterprise workspace and wonders what happens to them.

In a domain claim, available on Enterprise plans only, anyone who isn't in the organization's identity provider (IdP) can't sign in to the Enterprise workspace. Their personal account is also deactivated at the 30-day deadline, so they are locked out until IT adds them to the IdP.

Beatriz should add the guides who need access to the IdP before enabling the claim. The claim flow shows which accounts are in the IdP and which aren't. She should then make sure all affected users are in it before the migration deadline.